A team runs a long-form writing assistant for novelists on `claude-opus-5-5`. After their code began shortening long chats into a summary, requests started failing with a 400 error: "The block is bound to a different conversation." The message gave no hint about what had changed.

That error comes from the prefix check in preserved thinking on the Claude API: each thinking block is tied to the content that came before it, and the check fails when that content differs. The message often names the change, but when it names nothing, the developer has to put the requests side by side and compare them.

For this team, a known cause fits. Sending a compaction block while leaving in place the messages it summarizes can produce this error. They should check whether the failing request holds both the compaction block and the original messages that it covers.